**Q: I sell a few things online and need product photos with no background. Is there anything in the Claude marketplace that does that?**

Yes. Background Remover is a plugin in the Claude marketplace built for that job. It takes a photo or image from your MegaScenes library, cuts the subject out, and gives it to you on a transparent PNG, an image file in which the area around the subject is see-through. Product shots are one of the uses its listing names, along with stickers, profile pictures and designs. Note where the input comes from: the listing describes the plugin as working on photos and images held in your MegaScenes library.